**I'm an admin and can't find "Share chats externally" anywhere in our Claude settings. Is it hidden, or do I need to unlock it?**

On Team and Enterprise plans, the setting would appear in Organization settings > Data and privacy, in the Sharing section. It lets members invite people outside the organization to view a chat by email. If you don't see it there, it isn't available for your organization.

Two kinds of organizations can't use it: HIPAA-ready organizations and organizations that use customer-managed encryption keys. Without the setting, chat sharing stays inside the organization, so members can invite only other members.